**What `CLAUDE_CODE_DISABLE_EXPERIMENTAL_BETAS=1` leaves in place**

`CLAUDE_CODE_DISABLE_EXPERIMENTAL_BETAS=1` stops Claude Code's pre-release capabilities but keeps these, among others:

* `anthropic-beta` values for extended context, interleaved thinking and effort
* The top-level `output_config.effort` field
* The adaptive reasoning `thinking` field
* `role: "system"` entries carrying mid-conversation system messages
* The OAuth `anthropic-beta` value that subscription authentication requires
* Anything developers add through `ANTHROPIC_BETAS` or `CLAUDE_CODE_EXTRA_BODY`
* The `anthropic-beta` value and `safeguards` field for auto mode's server-side classifier review, in sessions where that review stays on, such as when `/status` shows **Auto mode server** as `Enabled`